An analyst's dashboard app generates charts that she wants to present in a session as shared content. Her developer copied the argument list from the video-sending code, and the single-buffer call does not match.

The Zoom Video SDK for Windows handles custom shared content through `IZoomVideoSDKShareSource`, with callbacks `onShareSendStarted(IZoomVideoSDKShareSender* pSender)` and `onShareSendStopped()`. The first one passes the sender, which has two overloads:

```cpp
virtual ZoomVideoSDKErrors sendShareFrame(char* frameBuffer,
                                         int width, int height,
                                         int frameLength) = 0;
virtual ZoomVideoSDKErrors sendShareFrame(char* yBuffer, char* uBuffer, char* vBuffer,
                                         int width, int height,
                                         int frameLength,
                                         int rotation) = 0;
```

The single-buffer version of `sendShareFrame` has no rotation argument, which explains the mismatch, since both `sendVideoFrame` overloads take one. Rotation is accepted only by the version with separate Y, U and V buffers. The partner-built Zoom plugin's Windows reference documents this.